A maintainer of an accounting tool wakes up to broken invoices. A third-party service changed the shape of its responses without warning, and her code could not read them. She wants a design that survives the next change.

Anthropic's guide "How to integrate APIs seamlessly" (October 27, 2025) recommends three measures for API version and schema changes, a schema being the expected structure of the data.

1. Implement versioned clients that support multiple API versions simultaneously.
2. Use schema validation to catch breaking changes early.
3. Create adapter layers that translate between old and new response formats.

Applied to her tool, the client can talk to the old and new versions at the same time, validation flags a changed response early, and an adapter converts between the two formats. The guide also lists a related Claude Code prompt: "Generate contract tests for schema validation".